Retrying a 429 without bound is a mistake on the Claude Platform: if the monthly spend cap caused it, every attempt fails until access resumes. With Claude Managed Agents, and other APIs outside the Messages API that return this 429, a rate limit and the spend cap differ only in the `message` text, which should not be matched in code. A retry limit is the safeguard. What these APIs omit is the error code `enforced_spend_limit_reached`, which the Messages API supplies.